`token_endpoint_auth` holds the OAuth client secret of an `mcp_oauth` credential in a Claude Managed Agents (beta) vault, where credentials for MCP (Model Context Protocol) servers are stored. The key belongs inside the `refresh` block of the credential's `auth` array. In PHP its value is a small array with `type` set to `client_secret_post` and the secret under `client_secret`.

```php
$refresh = [
    'token_endpoint' => 'https://slack.com/api/oauth.v2.access',
    'client_id' => '1234567890.0987654321',
    'scope' => 'channels:read chat:write',
    'refresh_token' => 'xoxe-1-...',
    'token_endpoint_auth' => [
        'type' => 'client_secret_post',
        'client_secret' => 'abc123...',
    ],
];
```